# Skills in Claude: Availability and Setup by Plan

A skill gives Claude access to specialized knowledge or a workflow, which extends what it can do for you. Every Claude plan tier includes skills: Free, Pro, Max, Ultra, Team, and Enterprise. The feature depends on code execution, so that capability has to be enabled first. Outside the Claude apps, skills are available in Claude Code, and they are in beta for all API users who use the code execution tool.

Where you turn skills on depends on the kind of plan you have.

**Individual plans (Free, Pro, Max, Ultra).** Open Settings > Capabilities and check that "Code execution and file creation" is enabled. The updated Settings layout labels the same option "Create and edit files." After that, Customize > Skills is where you enable example skills and upload your own.

**Team and Enterprise plans.** The controls belong to the organization. In Organization settings > Plugins & skills, the "Policy" tab must have two options enabled: "Cloud code execution and file creation" (also called "Code execution and file creation") and "Skills." Team plans have the feature enabled by default at the organization level. On Enterprise plans, an owner must check that both options are on.

Owners of Team and Enterprise organizations have one more ability, called provisioning: they upload a skill so that it is supplied organization-wide, to all users. A member sees a provisioned skill in their own Skills list, marked with a team indicator, and can toggle it on or off according to preference.